Trusted sites and workflows a person already knows well are where Anthropic advises new users of its browser extension to begin. The advice also names what to avoid: health records, banking, password management, financial transactions, sensitive personal data and any credentials one would not share. This guidance covers Claude in Chrome, whose users are additionally told to make sure they comply with the acceptable use policy.